**Q: We call `GET /phone/call_history_detail/{callHistoryId}` in Zoom Phone. Since it already says "call history", I assumed it needs no migration. Correct?**

That assumption is mistaken. The Zoom Phone API migration map in the phone skill of the Zoom plugin (a partner-built Claude plugin in anthropics/knowledge-work-plugins) lists this endpoint as one that migrates, and its target is the call element endpoint:

```
GET /phone/call_history_detail/{callHistoryId} -> GET /phone/call_element/{call_element_id}
```

Two things differ in the new form. The resource in the path is `call_element` rather than `call_history_detail`, and the identifier is `call_element_id` rather than `callHistoryId`. The plugin's compatibility strategy also names `call_element_id` as one of the fields to standardize storage on.